Watching a subagent's text as it is generated takes a second connection in a multiagent Claude Managed Agents session. The session-level stream will never show it, since that stream previews the primary thread alone. The client opens the subagent's thread stream, `GET /v1/sessions/{sid}/threads/{tid}/stream`, with `event_deltas[]` set, and gives that connection a separate accumulator for its deltas. This follows from live previews being thread-scoped.